**Q: On a freshly set up laptop, the Claude tab in Claude Desktop on third-party (3P) says "Host Claude Code binary not available. Check that the download completed." What download is it talking about?**

It refers to the Claude CLI binary, the agent helper that Claude Desktop on 3P fetches from `downloads.claude.ai`. When that download fails and the device has no earlier version of the binary, sessions in the Claude tab fail to start. The app shows the message you saw, or **Couldn't download Claude Code**, or **Couldn't install Claude Code**.

Starting a new conversation or task makes another attempt. On a Linux device with the offline package, the same messages can mean that a file in the package is damaged.